**Q: When Claude drives a browser through the beta Messages API, what does one of its browser calls look like in JSON?**

Each browser action in the beta Messages API (`POST /v1/messages`) is one member of the `BetaBrowserToolUseBlock` union, and the members share an outer shape. The `type` is `"tool_use"`, `id` is a string, `name` identifies the action (for example `"read_network"`, `"find"` or `"left_click"`), and `toolset_name` is `"browser"`. The `input` object differs from action to action. An optional `caller` field, of type `BetaToolUseCaller`, records which party invoked the call: the model directly, or a server tool on its behalf. A `find` call with a placeholder `id` looks like this:

```json
{
  "type": "tool_use",
  "id": "example_id_1",
  "name": "find",
  "toolset_name": "browser",
  "input": { "query": "search bar" }
}
```